"Payment declined. Your card was declined by your bank. Try a different card or contact your bank." Those three sentences tell a user, in order, what went wrong, the cause and the way to resolve it. The message illustrates a structure written as "What happened + Why + How to fix", which is how the ux-copy skill in Anthropic's Design plugin says error messages should be composed.